A storage plan that is valid on one platform cannot simply be copied to another, because the list of data that must sit in your own bucket changes with the platform. Check first whether the workspace runs on Claude Platform, on Claude Platform on AWS, or on Claude Models on Google Cloud (Anthropic managed). Those are the three platforms with customer-owned storage, the bring-your-own-bucket part of Enterprise Frontier Safeguards (EFS), which is in beta.